**Q: Which role does tool output go under in the Claude API? I was about to add it as an assistant message, since the user didn't type it.**

It belongs in a user message. Each iteration of a tool-use loop adds two messages to the history, in this order. First comes Claude's full previous response under the `assistant` role. Second comes a `user` message whose content holds the `tool_result` block, or several blocks if several tools ran. With the Anthropic Python SDK:

```python
messages.append({"role": "assistant", "content": response.content})
messages.append({
    "role": "user",
    "content": [{
        "type": "tool_result",
        "tool_use_id": tool_use.id,
        "content": json.dumps(result),
    }],
})
```

In this snippet, `tool_use` is the block in which Claude requested the tool, and `result` is what your tool returned. The `tool_use_id` must match that block's `id`.